# Design Note: How the Course's Structure Matches Its Goals

"Deploying Claude Enterprise with Confidence: The five decisions that shape your rollout" is a Claude Academy course in which learners make the configuration decisions that shape how Claude works for their organization and write them into a rollout plan. Its structure lines up with the skills it teaches.

**Sequence.** The five decisions are Structure & Identity, Access, Governance, Spend, and Visibility. They are interdependent, and the lessons take them in the order of those dependencies. One of the stated outcomes corresponds to this: learners should be able to read how the decisions connect and predict how a change to a single setting cascades across the rest.

**Lesson pattern.** Each decision lesson has three fixed steps, and each step pairs with a skill.

| Step in the lesson | Related skill |
|---|---|
| Your decision | Making and defending the five configuration decisions |
| The choices you can make | Choosing among the options for each decision |
| If you change this later | Weighing what it costs to change your mind later |

The third step and the dependency order address connected questions. The step asks what happens when a decision is reversed, and the dependencies mean that a reversal can reach settings under the other decisions.